Priya maintains a small MCP server that lets warehouse staff look up stock levels by asking Claude. An MCP server exposes tools, which are functions that Claude can call with inputs. So far she has checked her tools by writing throwaway scripts that import the functions directly, which tells her nothing about what travels over MCP.

The MCP Inspector is the tool for this job. It is a testing tool made by the maintainers of MCP, and developers run it on their own computers, either in a web browser or on the command line. Priya can point it at her server, see the list of tools, pick one, send inputs and read the result the server returns. For a Python server she starts it with:

```bash
npx @modelcontextprotocol/inspector python path/to/server.py
```